Connecting Claude Desktop on 3P (third-party) to Claude Models on Google Cloud (Anthropic managed) involves telling the app which Google Cloud project holds the subscription to that service. The ID of the subscribed project goes into a string setting that the app displays as "Google Cloud project ID". Claude Desktop has supported this setting since version 19.9903.0, under the managed-configuration key `inferenceAnthropicGoogleCloudProjectId`.